**Orchestrator-workers pattern**

The orchestrator-workers pattern is a workflow for applications built on large language models (LLMs), presented in a Claude Cookbook recipe that Anthropic published on December 19, 2024. One central LLM, the orchestrator, studies each incoming task and works out dynamically which subtasks would be most valuable for that case. It hands those subtasks to specialized LLMs called workers, and it then synthesizes what the workers return into a combined result.